A court-reporting firm's transcript indexer runs on Claude Haiku 4.5, while its older summarizer runs on Claude Sonnet 4. Each sends a handful of opt-in strings that nobody has touched in a year. Which ones survive the move to Claude Sonnet 5.6?

Those strings are beta headers, and Claude Sonnet 5.6 doesn't need several of them. Code from Claude Haiku 4.5, Claude Sonnet 4.5, or Claude Sonnet 4 should drop these two:

```text
context-1m-2025-08-07
interleaved-thinking-2025-05-14
```

The second is unnecessary because adaptive thinking runs between tool calls automatically. The Claude Sonnet 4 summarizer has two more to remove:

```text
output-128k-2025-02-19
token-efficient-tools-2025-02-19
```

If either service sends `fine-grained-tool-streaming-2025-05-14`, replace it with `eager_input_streaming: true` on each user-defined tool that needs it.